**When Claude may read content that carries a blocked label**

Blocked content can still reach Claude during one specific gap: the period when an add-in for Word, Excel, PowerPoint, or Outlook is unable to load the organization's list of blocked Microsoft Purview sensitivity labels. Until that list loads, Claude may read files or email that would otherwise be off limits. Anthropic gave this warning on November 18, 2026 when it announced sensitivity label blocking, a best-effort public beta for Claude Enterprise plans.